Claude Tag supports private exchanges: a user can send @Claude a direct message. Anthropic's article "Building effective human-agent teams" names this option, along with the existing Claude.ai and Claude Cowork applications, for sensitive interactions that need to stay between a single human and AI. According to Anthropic, these tools give Claude access to private information via the user's personal MCP connectors, and the conversation and what the user shares with the agent remain private.